An open-air cinema's staff assistant asks a forecast provider whether tonight's screening will stay dry. When the provider is down, the developer's code swallows the exception and sends Claude nothing at all for that call.

The Claude API expects an answer to every `tool_use` block, the block in which Claude requests a client tool (one that the developer's code runs), even when the tool failed. A failure is reported as a `tool_result` block in a `user` message:

```json
{
  "role": "user",
  "content": [
    {
      "type": "tool_result",
      "tool_use_id": "toolu_01A09q90qw90lq917835lq9",
      "content": "ConnectionError: the weather service API is not available (HTTP 500)",
      "is_error": true
    }
  ]
}
```

`tool_use_id` holds the `id` of the `tool_use` block being answered, `content` carries the error message, and `"is_error": true` marks the call as failed. Claude might request the tool again afterward, so the loop should cap its retries.